**Why an approved AI practice can be missed by the weekly sweep**

An AI practice agreed in email, in Slack or through an informal decision will not show up in a policy drift sweep. The same is true of an AI Impact Assessment (AIA) or triage result that was never saved to the configured outputs folder, and nothing in the skill forces anyone to save it there. A team without saved outputs can still describe a proposed practice through direct query mode, which does not depend on them. These limits apply to the `policy-monitor` skill of the `ai-governance-legal` plugin in anthropics/claude-for-legal.